# Briefing for plant staff: the Operations page in Claude for Manufacturing

**What it shows.** The Operations command-center page of the Claude for Manufacturing plugin carries the morning numbers, the downtime log, exceptions and the maintenance picture. Its rules are in the plugin's shared file `command-center.md`.

**Where it comes from.** Chain 3 runs nightly and is the only publisher of the live Operations dashboard. Chain 4 feeds the page on a breakdown, but it offers the page in the conversation instead of publishing. The `daily-production-report` skill does the same when run alone. The restriction exists because two pages showing the same numbers set a meeting arguing about which one is right.

**How to read a quiet section.** Absent is not zero, per `absent-is-not-zero.md`, so a section with no data says so. On a quality section, for instance, "no open corrective actions in this window" is different from an empty heading, and different again from "we could not read the quality library."

**How it looks and who sees what.** House style from `artifact-style.md` applies to pages, except that a controlled document stays in the plant's own template. Sensitive values on command-center pages follow the audience rule in `secret-config.md`; its example is the Sales page, where a customer's version has no margin line and an internal version may.

**What remains your job.** The plugin never closes the ticket, updates the record, sends the mail or posts to a channel. Asked to do one of these, a skill produces the ready-to-use text, such as a close-out note or channel message labelled as a draft, and states that you perform the action. It must not say "confirm the channel and I will post exactly this", because the post would never come.